An organization webhook endpoint (beta, Claude API) starts depending on the default workspace's customer-managed encryption key the moment that key encrypts any of its `name`, `description`, or signing secret. From then on, the endpoint is affected whenever Anthropic can't use the key. Its deliveries fail for every event type, and get and delete requests for it fail too. The failing requests usually return a `500` error.